**Found an approve-all loop for Claude Managed Agents. Can I reuse it across every session we run?**

Only in some. The pattern belongs in a session that has no custom tools and doesn't run in a self-hosted sandbox. Where both conditions hold, this Python loop for Claude Managed Agents (beta) allows each blocked call and exits when the turn ends:

```python
with client.beta.sessions.events.stream(session.id) as stream:
    for event in stream:
        if event.type == "session.status_idle" and (stop_reason := event.stop_reason):
            match stop_reason.type:
                case "requires_action":
                    for event_id in stop_reason.event_ids:
                        client.beta.sessions.events.send(
                            session.id,
                            events=[
                                {
                                    "type": "user.tool_confirmation",
                                    "tool_use_id": event_id,
                                    "result": "allow",
                                },
                            ],
                        )
                case "end_turn":
                    break
```

The `requires_action` stop reason means calls are waiting on you, and `event_ids` lists them. The loop reacts only to idle events, so with workflow runs open or async tools, a call can wait for confirmation while the session stays `running`.